Getting a user's video onto a web page with the Zoom Video SDK takes two steps: await a call that hands back a video element, then insert that element into the DOM, for example with `container.appendChild(videoElement)`. The insertion is the app's own job. The call that supplies the element, as used in the Zoom plugin's troubleshooting guide, is `attachVideo()` on the media stream:

```javascript
// returns an element; the app appends it
const videoElement = await stream.attachVideo(userId, VideoQuality.Video_360P);
container.appendChild(videoElement);
```